**Q: Scoping's done. Do I just tell Claude to save the skill now?**

Read it first. A Claude skill is a set of written instructions, and Claude Academy's AI Fluency for Scientists (beta) course has you review them before anything is saved. In the chat where you scoped the skill, send:

```
Now write the skill. Show me the markdown instructions before you save it.
```

Go through the instructions and remove whatever is confusing or unnecessary. After that trim, tell Claude to save the skill, and choose a name that you will remember. If Claude can't save skills for you, ask it for a step-by-step guide instead.